ListSessions, CreateSession, GetSession, UpdateSession, DeleteSession and ArchiveSession are the six session operations of Claude Managed Agents, a beta API that needs the `anthropic-beta: managed-agents-2026-04-01` header.

```
GET    /v1/sessions                         ListSessions
POST   /v1/sessions                         CreateSession
GET    /v1/sessions/{session_id}            GetSession
POST   /v1/sessions/{session_id}            UpdateSession
DELETE /v1/sessions/{session_id}            DeleteSession
POST   /v1/sessions/{session_id}/archive    ArchiveSession
```

ListSessions returns paginated results. CreateSession requires a pre-created agent, the saved configuration that the session references. Sessions support both deletion and archiving, whereas agents support archiving alone.